Plugin command namespaces in Claude Code, labels such as `(plugin:plugin-name:utils)`, have several benefits according to the plugin-dev plugin's command-development skill: they group commands logically, appear in `/help` output, avoid name conflicts and organize related commands. The skill adds four naming conventions for plugin commands. Use descriptive action names, avoid generic names such as test or run, consider a plugin-specific prefix, and join multi-word names with hyphens.